**Where a changed Vertex AI project or Bedrock role is reported for Claude Desktop**

Suppose an administrator edits the Claude Desktop deployment configuration to use another Vertex AI project, Azure AI Foundry resource or tenant, or Bedrock sign-in account, role or region. The same goes for a new credential kind, the AWS region given to a credential helper program, the OAuth / OIDC / workforce client ids, audience or billing project, and the provider (`inference.provider`) or its region. All of these surface as setting paths, with values omitted, in `identity_settings_changed` on the Compliance API's `claude_desktop_deployment_configuration_updated` activity, read through `GET /v1/compliance/activities`.